Nadia consults for a firm that runs Claude Code behind a Claude apps gateway with spend limits, and she uses her own claude.ai Max plan for side projects. She would like one script for the bar at the bottom of Claude Code that reads cleanly in both places.

A Claude Code status line script can collect whichever segments the `rate_limits` object in its stdin JSON supplies: `5h:` and `7d:` percentages for Pro, Max, and Ultra subscribers, and `spend:` behind the gateway. It prints `[model] | segments`, or only `[model]` when no rate limit data is present, such as before the first API response. In Node.js, with `data` as the parsed JSON:

```javascript
const model = data.model.display_name;
const parts = [];
const fiveH = data.rate_limits?.five_hour?.used_percentage;
const week = data.rate_limits?.seven_day?.used_percentage;
if (fiveH != null) parts.push(`5h: ${Math.round(fiveH)}%`);
if (week != null) parts.push(`7d: ${Math.round(week)}%`);

const spend = data.rate_limits?.spend_limit;
if (spend?.used_percentage != null) {
    parts.push(spend.used_usd != null
        ? `spend: $${spend.used_usd} / $${spend.limit_usd}`
        : `spend: ${Math.round(spend.used_percentage)}%`);
}

console.log(parts.length ? `[${model}] | ${parts.join(' ')}` : `[${model}]`);
```